`authorization_pending`, `slow_down` and `expired_token` are responses a device can receive when it polls `POST /oauth/token` in Zoom's Device Authorization Flow. The Zoom plugin's OAuth flows guide pairs each with an action. On `authorization_pending` the device keeps polling, on `slow_down` it increases the interval between polls, and on `expired_token` it restarts the flow. A response that contains `access_token` and `refresh_token` means success.